An operations engineer runs a grocery shopping agent on several server processes. He wants limits on how many of one item a cart line can hold and on how many lines a cart can have, and he wonders whether the limits survive two processes handling the same cart.

In the reference shopping agent of anthropics/commerce-agents, `max_quantity_per_item` caps the line after the write and `max_cart_lines` caps the cart. `gated_add_to_cart` in `shopping_agent/gates.py` enforces both under a session lock, and the caps are set in `shopping_agent/config.py`. The lock is per process, so it does not cover his case on its own. For that reason the `StorefrontBackend` cart methods enforce the caps too. Eligibility, pricing and inventory are also the backend's responsibility, in both the shopping role and the merchant role.